When `organization_media_urls_disabled` comes back from a Claude API request, the cause is a setting in the Claude Console, where an organization admin has turned off PDFs by URL. With that setting in place, a request whose `document` block points to a PDF's web address fails. Two source kinds remain as alternatives: base64-encoded data in the request, or a `file_id` from a Files API upload.